**`AuthToken` versus `ApiKey`**

`AuthToken` accepts an access token in the Anthropic C# SDK, for example a token that Workload Identity Federation issues. Its counterpart `ApiKey` accepts a Developer API key. Setting one of them on `AnthropicClient` is how a developer supplies the Claude API credential directly:

```csharp
using Anthropic;

AnthropicClient client = new() { AuthToken = "my-access-token" };
```

The string shown is a placeholder for a real access token.